# Design note: administrator controls touched by Claude Code 2.1.327

This note is for administrators who deploy Claude Code with managed settings, a gateway or Anthropic-hosted cloud sessions. It records four changes from version 2.1.327 (November 17, 2026).

**Gateway hint headers.** The release added `x-claude-code-managed-settings-checksum` to the hint headers that Claude Code sends to a gateway. The header is sent where managed settings set this variable:

```
CLAUDE_CODE_GATEWAY_HINT_HEADERS=1
```

Deployments that had already set it were included, so their gateways receive the new header with no further opt-in.

**Billing groups.** A new `attributionProject` setting named the billing group of a session. It was added for Claude apps gateways that set `admin.billing_group_tag`, so the gateway's configuration is the condition to check first.

**Code Mode.** Code Mode is the Claude Code mode in which Claude works through scripts. It used to refuse to start when an installed mod hooked tool calls, and 2.1.327 ended that refusal. An organization that wants Code Mode off should not count on such a mod to block it. An administrator can still keep Code Mode off in managed settings.

**Repository settings in the cloud.** Anthropic-hosted cloud sessions were changed to ignore more of a repository's flag and plugin delivery settings. One result was named explicitly: a repository's `CLAUDE_CODE_DISABLE_NONESSENTIAL_TRAFFIC` acts at most as `DISABLE_TELEMETRY` in those sessions. A design that expects the repository's variable to do more than that in an Anthropic-hosted cloud session needs revisiting.